While checking a list of accounts for the Lindqvist family, a senior planner sees one set apart from the rest. Anna Lindqvist appears on it only because she can view it, and he wants to know how such an account is supposed to be presented.

The rules for account-only systems in Anthropic's Claude for Financial Advisors plugin cover custodians and similar systems that record accounts and owners. Where the system gives each person's role, Claude is told to list an account whose only match is a non-owner apart from the others, with the role beside the name in this form:

```
[name] is [role] on this account, not an owner
```

For Anna, the role would be view-only contact. The rules add that Claude must never present that account as the household's own, because owner records can list people who have authority over an account but don't own it.